# Review comments on a draft Claude Tag audit runbook

A team drafted four runbook steps for Owners who use the Claude Tag Activity page. The reviewer's comments follow each step.

**Draft step 1:** "Download the day's file from the Network events tab."

*Comment:* The export is hourly. You select a date and an hour, and you receive JSON describing the outbound requests that Claude made through Agent Proxy. Reword the step accordingly.

**Draft step 2:** "If the request isn't in the export, close the question: Claude never made it."

*Comment:* This conclusion is unsound. The export is best effort, it leaves out some Git and MCP traffic, and a request can go through with no entry. Add a check of the connected service's audit log. On the Enterprise plan with the Compliance API enabled, add the session's transcript too, since it includes Claude's tool calls and their results.

**Draft step 3:** "Treat any entry without a response status as a failed request."

*Comment:* We run a self-hosted Agent Proxy. For a request that such a proxy forwards itself, the entry records Anthropic's answer to the proxy rather than the fact that the proxy sent the request. The missing status follows from that, so the step can't infer failure from it.

**Draft step 4:** "If a routine is responsible, delete it."

*Comment:* Mention the other options. The **Scheduled work** tab lists the routines set up in channels across the organization and has a **Scope** filter for finding them. The **⋮** menu on each row offers actions such as **View details**, **Pause** or **Resume**, and **Delete**.